**I'm new to running Managed Agents through AWS. Which host do I call to get a session, and how do I authenticate? I was about to look for an Anthropic API key.**

The reference example for the beta Get Session (Amazon Bedrock) endpoint uses AWS credentials. It sends the request to a regional Bedrock host, `https://bedrock.$AWS_REGION.amazonaws.com`, where `$AWS_REGION` is your AWS region. The request is signed with SigV4, AWS's request-signing scheme, using the string `aws:amz:$AWS_REGION:bedrock`. Your AWS session token travels separately in the `x-amz-security-token` header.

In curl, the authentication flags are:

```bash
--aws-sigv4 "aws:amz:$AWS_REGION:bedrock" \
--user "$AWS_ACCESS_KEY_ID:$AWS_SECRET_ACCESS_KEY" \
-H "x-amz-security-token: $AWS_SESSION_TOKEN"
```

The region appears twice, once in the hostname and once in the signing string, and the example fills both from the same variable.